The turn structure rules for extended thinking (type `"enabled"`, deprecated) on Claude Platform concern how assistant turns begin. A model such as Claude Opus 4.5 or Claude Haiku 4.5 thinks at the start of every assistant turn that the developer hasn't prefilled. A request's final assistant turn must open with a thinking block, and when it doesn't, the API serves that request with thinking off. On models that accept prefill, a prefilled response is served with thinking off too.